# Memo to administrators: before the quarterly plugin cleanup

**Subject:** trimming plugins from our Bundles with the Claude Tag API (beta, Claude Enterprise only)

Each Bundle holds the plugins and other access that Claude Tag uses in the Slack channels where it is attached. Please read these points before sending any update.

**An export doesn't show what is dead.** Get Bundle Plugins lists what a Bundle holds, with no sign of whether a plugin loads. You may see plugins hidden from members since they were added, plugins that stopped loading after deletion, content scanning or the hiding of their marketplace, and claude.ai entries that aren't plugin IDs. Returning them unchanged is allowed.

**Omission from a list is deletion.** Update Bundle Plugins replaces the list with the IDs that you send in `plugin_ids`, ignoring repeats. An empty list or `null` clears everything: `[]` in JSON, `[]string{}` in Go, `List.of()` in Java, `--plugin-id '[]'` in the CLI. Only leaving out the field itself changes nothing.

**Undoing a removal may fail.** The API restores a removed plugin only if the organization has no restriction on changes and the plugin still meets the conditions for adding plugins. Meeting them can mean clearing the plugin's `not_available` settings or group settings, which can open it to more members. If that becomes necessary, record the settings first and put them back once every affected Bundle has the plugin again.

**Removal isn't instant for work in progress.** A running session might keep a plugin that you took out, and it won't pick up one that you add. The new list applies to sessions that start after the update.